Where a Claude Code plugin marketplace is kept determines its type. A GitHub repository uses `github` plus `repo`, and a git repository addressed by URL uses `git` plus `url`. A `marketplace.json` file reached over a direct link uses `url` plus `url`, whereas the same file on disk uses `file` plus `path`. A local filesystem path uses `directory` plus `path`. A marketplace written into the settings file itself uses `settings` plus `name` and `plugins`. These six are the forms of the `source` object in an `extraKnownMarketplaces` entry.